**Q: I assumed the only way to silence multi-agent-swarm's idle notifications is to delete its settings file. Is that right?**

No, there are two ways. In the multi-agent-swarm Claude Code plugin, the hook script `hooks/agent-stop-notification.sh` notifies the coordinator when an agent becomes idle. It exits 0 immediately if `.claude/multi-agent-swarm.local.md` does not exist, but it also exits 0 without notifying when the file's `enabled` frontmatter field is anything other than `true`:

```bash
SWARM_STATE_FILE=".claude/multi-agent-swarm.local.md"

# Quick exit if no swarm active
if [[ ! -f "$SWARM_STATE_FILE" ]]; then
  exit 0
fi
```

```bash
# Check if enabled
if [[ "$ENABLED" != "true" ]]; then
  exit 0
fi
```

Changing `enabled` therefore stops the notifications while the file and its task assignment stay in place.